**During OAuth sign-in to an MCP server behind a Claude Enterprise MCP tunnel, who actually makes the network requests? I'm trying to work out which endpoints must be reachable from where.**

Two parties make calls, and they have different reach.

| Caller | Calls | Must be |
| --- | --- | --- |
| The member's browser | Authorization endpoint | Public, or on a corporate network that the device is on |
| Claude | Metadata, token endpoint, any dynamic client registration endpoint | Public, or on a tunnel hostname |

A tunnel hostname is an address such as `https://auth.abc123.tunnel.anthropic.com`, formed from a route name and the tunnel domain. It accepts connections from Claude alone. A browser can't load it, which rules it out for the authorization endpoint.